**`-api-version auto` in `cma-dispatcher`**

`-api-version auto` lets `cma-dispatcher`, which provisions sandbox pods for CMA sessions, pick the Kubernetes Agent Sandbox API version from what the cluster serves. It takes `v1beta1` when both `sandboxes` and `sandboxtemplates` are served at that version. Failing that, it takes `v1alpha1` when both are served there. If neither version offers both resources, the dispatcher does not start. The question is asked a single time, at startup, so a dispatcher that took `v1alpha1` needs a restart when the cluster stops serving it. The setting also requires `-claim-mode`.